**Retrospective: a Claude migration search that stopped without finding savings**

*This is an illustrative write-up of an eval-driven cost-reduction search.*

Our goal was to move a multi-step research assistant from an older Claude model to a current one at lower cost and equal or better quality. We laid out a grid with model tiers as rows (most capable on top) and effort notches as columns (low to high), and we registered a quality floor before round 1.

**What the diagnostic predicted.** The round-0 diagnostic, a look at the workload before any grid spending, showed a high output-token share, many turns per task and real sensitivity to effort. That profile usually finds its winner near the low-effort cells of the top rows, so we reserved our repeat runs there. The opposite profile (input-heavy, single-shot, effort-flat) is the exception class: per-token price dominates, the walk descends quickly, and repeats belong in the bottom rows. Either profile would have given us the same starting cell, because the diagnostic allocates repeats and has no say over entry.

**What happened.** We entered at low effort on the highest cost-plausible new-generation tier, which is that tier's cheapest cell. It missed the floor, so we stepped right. No cell had passed yet, which meant there was no incumbent cost to prune against, and nothing in the procedure bounded spending as effort rose along the row. This exposure is built in: it is what using the top row as a regime probe costs.

**Outcome.** Every cell in the top row missed the floor. That result places the eval at or above the models' capability frontier. We ended the search for savings and reported that, for this workload, upgrading is a question of quality.